**`Claude couldn't run /<name>. It runs only when you type it at the prompt.`**

Claude Code shows this message about a skill, with `/<name>` standing for the slash command that invokes it. The skill in question can be started only by the user, who types the command at the prompt. Claude cannot invoke that skill itself. To run it, enter `/<name>` at the prompt yourself, using the skill name that appears in the message.